**Decision record: baseline configuration for our pull request reviewer**

*Context.* We run a review agent on Claude Managed Agents (beta) through the Python SDK and want one agreed definition.

*Decision 1: model.* We use `claude-opus-5-6`. If we change models, the replacement must come from the list supported for GitHub access. The other Opus options are `claude-opus-5-5`, `claude-opus-5`, `claude-opus-4-8`, `claude-opus-4-7`, `claude-opus-4-6` and `claude-opus-4-5-20251101`. Sonnet offers `claude-sonnet-5-6`, `claude-sonnet-5-5`, `claude-sonnet-5` and `claude-sonnet-4-6`. Haiku offers `claude-haiku-5-5` and `claude-haiku-4-5-20251001`. Fable has `claude-fable-5-2`, `claude-fable-5-1` and `claude-fable-5`. Mythos has `claude-mythos-5-2`, `claude-mythos-5-1`, `claude-mythos-5` and `claude-mythos-preview`.

*Decision 2: tools.* The agent gets the agent toolset with `web_search` and `web_fetch` disabled, plus the tools of the GitHub MCP server.

```python
agent = client.beta.agents.create(
    name="Code Reviewer",
    model="claude-opus-5-6",
    system="You are a code review assistant with access to GitHub.",
    mcp_servers=[
        {"type": "url", "name": "github", "url": "https://api.githubcopilot.com/mcp/"},
    ],
    tools=[
        {
            "type": "agent_toolset_20260401",
            "configs": [
                {"name": "web_search", "enabled": False},
                {"name": "web_fetch", "enabled": False},
            ],
        },
        {"type": "mcp_toolset", "mcp_server_name": "github"},
    ],
)
```

Anyone who renames the server must also update `mcp_server_name`, because the toolset refers to the server by name.

*Decision 3: token.* We use a fine-grained personal access token with minimum permissions and avoid tokens with wide account access. Cloning private repositories and creating pull requests each require `repo`. Reading or creating issues requires `repo` for private repositories or `public_repo` otherwise.

*Known property: retention.* Sessions are stateful, and review transcripts persist until we delete them. Managed Agents is not eligible for zero data retention (ZDR), apart from self-hosted Managed Agents under Legacy ZDR.